**I cloned a repo that commits a `.claude/settings.json` approving its own MCP servers. Running `claude mcp list` shows `⏸ Pending approval` instead of starting them. Shouldn't the repo's approval be enough?**

Not in an untrusted workspace. Claude Code 2.1.196, released June 29, 2026, made a security change for this case. These two commands stopped spawning `.mcp.json` servers that a repo had self-approved through a committed `.claude/settings.json`:

```bash
claude mcp list
claude mcp get
```

Self-approval here means that the repository defines MCP (Model Context Protocol) servers in `.mcp.json` and also ships the settings file that approves them. In untrusted workspaces, the release made such servers show `⏸ Pending approval`, which is the status you are seeing.